**Orchestrator prompts: which Claude models have subagent advice?**

*Building an orchestrator that hands work to helper agents. Model-specific notes anywhere?*

Three of Anthropic's per-model prompting guides list working with subagents, the helper agents that a main agent passes work to, among their topics. "Prompting Claude Fable 5.2" calls it subagent delegation, and that guide applies to Claude Mythos 5.2 as well. "Prompting Claude Opus 5" and "Prompting Claude Opus 4.8" both call it subagent control.

If your orchestrator runs on one of those models, start with its guide and then read the general techniques, which include agentic systems. If it runs on a different Claude model and you want to borrow a subagent technique that names Claude Opus 5, Claude Opus 4.8 or Claude Fable 5.2, check it against your own evaluations first.